**We've checked the policy, the consent, and the network, and one employee still can't stay signed in to Claude for Intune. Who do I go to, and what should I send?**

Contact Anthropic support, which can look up the cause. Include three details: the employee's email address, the time of the sign-in attempt along with its time zone, and the version of the Claude for Intune app. The reply may describe the problem by its Intune error code. Code 225 means no policy, that is, no app-protection policy applies to the employee. Code 203 refers to consent, and code 200 means no license.